Reading members' limits and adding or removing an individual override takes four endpoints in a Claude Enterprise organization. `GET /v1/organizations/spend_limits/effective` reports effective limits with period-to-date spend, and `GET /v1/organizations/spend_limits/{spend_limit_id}` fetches a configured limit by ID. `POST /v1/organizations/spend_limits` sets a per-user override, while `DELETE /v1/organizations/spend_limits/{spend_limit_id}` clears one. Together these make up the spend limits resource, half of the eight-endpoint Spend Limits API. The remaining four endpoints form the spend limit increase requests resource.